**Is there something extra I have to install to get the MCP converters in Anthropic's Rust SDK? I've been hunting for an hour.**

You can stop looking: the Anthropic Rust SDK doesn't have client-side MCP helpers. Those helpers, which convert Model Context Protocol (MCP) tools, prompts and resources into Claude API types, are available for Python, TypeScript, C#, Go, Java, PHP and Ruby.

From Rust, you use a remote MCP server's tools by setting the `mcp_servers` API parameter of the MCP connector (beta), which needs no MCP client in your code. It suits servers that are accessible by URL when you only need tools. Pair each server with an `mcp_toolset` in `tools`:

```json
{
  "mcp_servers": [
    {
      "type": "url",
      "url": "https://mcp.example1.com/sse",
      "name": "mcp-server-1",
      "authorization_token": "TOKEN1"
    }
  ],
  "tools": [
    {
      "type": "mcp_toolset",
      "mcp_server_name": "mcp-server-1"
    }
  ]
}
```